**Should validation scripts in an Agent Skill keep their output minimal? I've always written quiet command-line tools.**

Go the other way here. In a Skill, Claude uses the validator's messages to fix the issues, so make the script verbose and its errors specific. A good message names what failed and shows the valid alternatives:

```text
Field 'signature_date' not found. Available fields: customer_name, order_total, signature_date_signed
```

That one line identifies the bad reference, `signature_date`, and lists the real field names, including `signature_date_signed`. This matters in the plan-validate-execute pattern, where Claude writes a structured plan, a script checks it before execution, and Claude can iterate on the plan without touching the original files.